**"Available datasets" in a domain-organized `SKILL.md`**

"Available datasets" is the navigation list in the `SKILL.md` of Anthropic's BigQuery example, an Agent Skill whose content is split into one reference file per domain. Each entry names a domain, summarizes its topics and links its file. A "Quick search" section can follow with grep commands for finding specific metrics. Together they make `SKILL.md` an overview and a navigation aid.

````markdown
## Available datasets

**Product**: API usage, features, adoption → See [reference/product.md](reference/product.md)

## Quick search

Find specific metrics using grep:

```bash
grep -i "api usage" reference/product.md
```
````